On claude.ai and in the Claude apps, Claude Fable 5.1 runs with a system prompt, and Anthropic has made the text of that prompt available to read. It sits among the Claude Platform release notes, under system prompts, in an entry named after the model. To see the wording used in those products, open https://platform.claude.com/docs/en/release-notes/system-prompts/claude-fable-5-1. The last segment of the address, `claude-fable-5-1`, matches the model's ID on the Claude API.